An administrator who wants to push corrected files to a plugin that a member owns cannot do it with the Claude Plugins API; that member has to store the update in claude.ai. Where the organization is the owner, the API upload is available, though an unpinned plugin may be withheld from members by content scanning after the upload. Both rules describe plugins that live in a `manual` marketplace.